`name` is an optional string body parameter of the Claude API's beta Update Federation Rule endpoint. It replaces the federation rule's slug identifier, which is made of lowercase letters, digits and hyphens and runs from 1 to 255 characters. The slug has to be unique within the organization, and a duplicate name returns 409.

```json
{"name": "prod-deploy-pipeline"}
```